Lena, a product operations analyst, wants a weekly digest of discussion on the prototypes her team publishes as Claude artifacts: who weighed in, which threads closed, and ideally what people wrote.

The Compliance API covers the first two. `GET /v1/compliance/activities` returns a `claude_artifact_commented` activity (`ClaudeArtifactCommented`) for comment activity on a published artifact: a comment was added, a thread's resolved state was changed, or a thread was deleted. The `actor` is the user who performed the action, `claude_artifact_id` identifies the artifact, and `comment_action` says what happened.

```
GET /v1/compliance/activities?activity_types[]=claude_artifact_commented
```

The wording of the comments is not available from these records. The comment text is stored with the artifact and is not part of the activity, so Lena's digest can report who did what on which artifact, but cannot quote anyone from this feed.